Per-server config is the environment configuration for one server in a Model Context Protocol (MCP) client's config file. It is the place to give each local server its own narrowly scoped credentials, for example a fine-grained access token limited to one repository. No credential should be inherited from the user's shell, and none should be reused across servers. Because client config files sit in a predictable place on disk, long-lived secrets are better kept in the operating system's secret store where the client supports referencing it.